**Q: In the Pluto example for Claude Enterprise, does only the payments team get the shorter retention period?**

No, it applies to everyone there. Pluto, Claude Academy's example company, sets its organization-wide retention to the shorter window that its regulated Payments & Trust function requires. Pluto runs one organization for all five business units, and Payments & Trust is the reason that organization's window is the shorter one.

Two other visibility choices go with it. The Compliance API is on, and there is a named reader in the security review. Retention is one of the four hard-to-undo settings in a Claude Enterprise rollout, so before the stakeholder kickoff it should be either decided or with an owner who has a decide-by date.